Decoding tokens from several pods of a meeting-notes product on Azure Kubernetes Service (AKS), a developer notices that each expires after a slightly different time, all well under two hours. A colleague's VM tokens last a day, so she suspects a fault.

The difference is expected. Microsoft Entra `client_credentials` tokens obtained through Entra Workload Identity on AKS default to a random 60- to 90-minute window between `iat` and `exp`. Managed identity tokens, such as those on VMs, carry up to 24 hours.

This matters for `max_jwt_lifetime_seconds` on the Anthropic federation issuer in Workload Identity Federation. The Claude Console's **Connect workload** wizard sets `7500`, which covers the AKS default. A tenant token-lifetime policy or Continuous Access Evaluation can extend the lifetime, and the setting must rise to match if `exp` minus `iat` exceeds 7,500 seconds. A tenant that also runs managed identity workloads uses `86400`, which covers both paths.